How little can a researcher write and still get a working Claude Code plugin? Ingrid has one command she wants to try this afternoon and no interest in filling out metadata yet.

The bare minimum is a manifest containing only the `name` field. It goes at `.claude-plugin/plugin.json`, in the `.claude-plugin/` directory at the plugin root:

```json
{
  "name": "hello-world"
}
```

A manifest this small relies entirely on default directory discovery. It lists no component paths, so Claude Code finds components in the standard locations, such as `./commands/`, `./agents/` and `./skills/`. Ingrid places her command definition in `./commands/`, gives the plugin a kebab-case name, and adds nothing else to the file.